**Code review: workspace cleanup and membership script**

This pull request uses the Anthropic Python SDK and the Claude Platform Admin API to inventory workspaces (divisions of an organization), adjust membership and retire an old workspace.

```python
import anthropic

client = anthropic.Anthropic()
ws = "wrkspc_01JwQvzr7rXLA5AGx3HKfFUJ"
user = "user_01WxYzAbCdEfGhJkMnPqRsTu"

# Print the first ten workspaces, default included
for workspace in client.organization.workspaces.list(limit=10, include_archived=False):
    print(workspace.id, workspace.name)

client.organization.workspaces.members.add(
    ws, user_id=user, workspace_role="workspace_developer"
)
client.organization.workspaces.members.update(
    ws, workspace_id=user, workspace_role="workspace_admin"  # bug
)
client.organization.workspaces.archive(ws)
```

**Comment 1.** The loop does not stop at ten. The SDK keeps fetching pages while you iterate, so `limit` controls page size only. Break out of the loop if you want a fixed total.

**Comment 2.** The default workspace will be missing from this output. List Workspaces returns it only for requests that pass `include_default=true`. Its ID is also visible in the **ID** column of the Console page at `platform.claude.com/settings/workspaces`.

**Comment 3.** The `add` call is correct, with the workspace ID first and `user_id` as a keyword. Consider keeping the result and logging its `user_id` and `workspace_role`.

**Comment 4.** The `update` call has its IDs swapped. Both `update` and `remove` expect the user ID positionally:

```python
client.organization.workspaces.members.update(
    user, workspace_id=ws, workspace_role="workspace_admin"
)
client.organization.workspaces.members.remove(user, workspace_id=ws)
```

**Comment 5.** Passing the workspace ID to `archive` is right, but the return value is discarded. Print its `id` and `archived_at` as confirmation. Since archiving is irreversible, please move this call out of the routine script.